An operations lead at a small design studio is reviewing an add-on that a teammate wants for sharing project briefs from Claude. She asks for an exact inventory of the actions it can take.

The add-on is grtwo-docs, a plugin in the Claude marketplace, and it provides five tools:

```
publish_document
get_document
list_documents
update_document
delete_document
```

Those names line up with the plugin's stated abilities: publishing Markdown or HTML as a public or restricted grtwo-docs link, retrieving content by slug (a document's short identifier), listing the user's documents, updating titles and body text, and deleting documents that are no longer needed. Two of the five read existing material, while the other three create, change or remove a document. The teammate would connect with OAuth through a grtwo-docs account, and a Pro or Pro Plus subscription is required.